A Bundle's target sets its reach in Claude Tag. A Bundle is a named set of access for Claude in Slack, and each attachment of it is a Bundle target. Take one named Support tools: attached to the support channel, it is usable by Claude in that channel. Attached to the workspace, it is usable across the workspace, in public and private channels. A channel's members can use its Bundles through Claude, so sensitive Bundles should be attached only to private channels. The Claude Tag API that makes these attachments is a beta for Claude Enterprise organizations only.